**Moving off Text Completions in the Anthropic Python SDK**

Every current model is served through the Messages API, the recommended interface since 2023, and in version 1 of the Anthropic Python SDK the older Text Completions interface is gone. A script written for `0.x` that calls `client.completions.create()` must switch to `client.messages.create()`. There is no renamed equivalent to look for when it comes to the prompt constants: `anthropic.HUMAN_PROMPT` and `anthropic.AI_PROMPT` were deleted outright as part of the same removal.

```python
# 0.x only
from anthropic import HUMAN_PROMPT, AI_PROMPT
client.completions.create(...)

# v1
client.messages.create(...)
```